`isolation: worktree` in a subagent's frontmatter gives that subagent its own separate git worktree in Claude Code. Passing `isolation: "worktree"` when spawning the subagent does the same. Without either, a subagent spawned by a background session inherits the session's working directory. Once the session is in a worktree, the subagent's file edits therefore land in that worktree and not in your working copy.